**`gatewayInternalNetworks` managed setting**

`gatewayInternalNetworks` is a Claude Code managed setting that was added in version 2.1.268 on September 10, 2026. It let administrators allow the `/login` command to sign in to a Claude apps gateway located on their organization's own public IPv4 block. The release note described the setting as one for administrators and named public IPv4 addresses belonging to the organization as its scope.